A reminder bot at an architecture studio waits for a new log event before telling anyone that a security sign-off stopped applying. No event comes, although today's results already show the sign-off as due for review.

The Security posture daily check, which uses the Compliance API on Claude Platform, does not wait here. Suppose the newest stored activity is `attested`, `changed`, or `renewed`, and its `created_at` equals the response's `attested_at`. If `state` is `review_due`, `check_passing`, or `setting_changed`, the verdict is Expected and the attestation is not in effect.

Act once on each new state, without waiting for an activity. The bot should remember which state it has handled, so that several days of `review_due` produce one reminder and a move to `setting_changed` produces another. A return to `in_force` resets this, so a later `review_due` is acted on again. A `null` `state` is treated as `in_force`.